**Slides for an annual general meeting from live fund data**

When a fund manager needs a branded deck to show limited partners (LPs) at the annual general meeting, or AGM, the figures can be drawn from live fund data held in Carta. Among them are the fund's performance, its net asset value (NAV) trend, benchmarks, the portfolio companies, how much capital has been deployed and the geography of the LPs. In the Carta Investors plugin for Claude, the skill that produces this deck is `carta-agm-deck-builder`.